To replace manual work in the Claude Console or in claude.ai Organization settings with a program, start with the credential and pick the API second. Token counts and cost come from the Usage and Cost Analytics API. Member changes go through the Admin API. Reports on Claude Code use, or on how people use Claude in Claude Enterprise, come from the Analytics APIs, and activity records come from the Compliance API. The credential obtained before any of these calls is an Admin API key or token.